Release managers at a drone-mapping company want a plain summary whenever the set of GitHub projects that Claude can write to from Slack changes. Today they diff exported lists by hand.

Claude Tag records this in the Activity Feed. Editing the repositories of a Bundle (the attachable configuration that events call a proxy profile) records `ccr_agent_proxy_profile_updated` with `github_installation_permissions` in `updated_fields`. Its `github_access_changes` field has one item for each GitHub organization whose access changed. Names of repositories that gained or lost write access are in `repos_added` and `repos_removed`, and their GitHub IDs are in `repo_ids_added` and `repo_ids_removed`.

One case needs separate handling. When the change adds or removes an `owner/*` entry, the item lists no repositories that gained or lost write access. Read `access_mode` and `previous_access_mode`, where `all` means `owner/*`. The Claude Tag API is in beta, for Claude Enterprise organizations only.